**Q: MCPB for Claude Desktop: do users install dependencies first? Do I need OAuth? Does it work offline?**

No, no, and yes. An MCP Bundle (MCPB, a `.mcpb` file) is a zip archive containing a local MCP server and a `manifest.json`, and it bundles all of its dependencies, so users have none to manage. OAuth is not required. The bundle also works offline; its server runs locally on the user's machine and communicates over stdio.

If you actually want OAuth flows with server-side token management, that need points to a remote connector, an MCP server that runs on your own servers over HTTPS, rather than to an MCPB.